**`retry-after` and `invalid_grant` during a Claude sign-in refresh**

`retry-after` and `invalid_grant` both matter when a refresh for signing in with Claude, a Beta Service, has to be repeated. After no response, a 429, or a 5xx, the app retries with the same `refresh_token`, and any `retry-after` header sets the minimum wait. `invalid_grant` is what the retry returns if the earlier request had actually completed. At that point the app has to sign the person in again.